On a concert ticketing assistant's usage dashboard, the bar for "seat lookups made by scripts" sits at zero while the "unknown origin" bar climbs. The requests declare the code execution tool as `code_execution_20260521`, and the developer's counting code matches on that same string.

The string is the bug. In a Claude API response, the `tool_use` block includes a `caller` field that identifies which caller invoked the tool. When code in the code execution sandbox made the call, response blocks always tag the caller as `code_execution_20260120`, whichever version the request declared. A request that uses `code_execution_20260521` therefore still gets calls tagged `code_execution_20260120`.

The dashboard should match on `code_execution_20260120` and stop deriving the expected tag from the request's tool version. The two values are interchangeable in a tool's `allowed_callers` array, but only the earlier one appears as the caller tag in responses.